**Q: I had a model generate the rubric for my Claude coding helper's eval. One line says "the API returns field X." It reads confidently, so can I trust it and move on?**

Verify it first. Any rubric criterion that asserts a checkable fact should be checked against the docs or the code before it is baked into the eval. Rubrics are as prone to hallucination as any other generated text, so a confident line may describe a field that doesn't exist. If the claim is false, the grader (the check or judge model applying the rubric) would be marking outputs against a wrong standard. Go through the rubric, pick out each factual assertion, and confirm it.